Handling a Claude Managed Agents session in C# (beta API) means answering two questions for every streamed event: what kind is it, and, for a tool call, may it run? The kind comes from pattern matching on `e.Value`. The permission, one of "allow", "ask" and "deny", comes from `e.EvaluatedPermission?.Raw()`, which is read on the outer item `e`. Both sit inside a loop over the stream opened with `WithRawResponse.StreamStreaming`:

```csharp
await foreach (var e in stream.Enumerate())
{
    string? permission = e.EvaluatedPermission?.Raw();
    if (e.Value is BetaManagedAgentsAgentCustomToolUseEvent call)
        Console.WriteLine($"{call.Name}: {permission}");
}
```